The built-in design style of Claude Opus 4.8 (warm cream backgrounds, serif display type, a terracotta or amber accent) is a poor fit for dashboards, dev tools, fintech, healthcare and enterprise apps. Because the style is persistent, projects of those kinds have to override it on purpose. Two approaches work reliably. The first is to specify a concrete alternative, such as exact colors, typography and layout. The second is to have Claude Opus 4.8 propose several visual options before it builds anything, so that the user picks the direction.